Should the tool use system prompt be added separately when estimating the fixed cost of Claude computer use? Not with the current toolset, whose overhead of about 4,500 input tokens already covers that prompt along with the member tool definitions. On Claude Sonnet 5 the default figure is about 4,590, and on other supported models about 4,520, falling by about 410 if `configs` disables `zoom`. The toolset is `computer_toolset_20260801`, billed under standard tool use pricing.